Defining an agent (model, prompt, tools, MCP servers, skills) and an environment (where it runs) sets up configuration in Claude Managed Agents. The actual task is carried out, and outputs are produced, by a live agent instance launched with references to both. The beta product calls that running instance a session, and starting it is the third step of the workflow, just before the application begins sending events.